**Q: How can I get the terminal login to actually show me my SSO token? Self-hosted Claude Managed Agents, and I need it for a raw HTTP call.**

Add `-print-env` to the terminal login command, and it prints a single sign-on token. The command also needs an address for your self-hosted server, in one of two forms: the server's `https://` address, or a port forward to `127.0.0.1`.

For a request such as pausing an agent, the token must belong to an administrator or to the agent's creator. Store it in `ANTHROPIC_AUTH_TOKEN`, unset `ANTHROPIC_API_KEY` in the same terminal, and send `Authorization: Bearer $ANTHROPIC_AUTH_TOKEN` in place of the `x-api-key` header. If you can't get a token, the server API key is the alternative, although the server's single sign-on settings can refuse it.